**I've been poking at the Research Desk sample in anthropics/cwc-workshops and I'm curious what the weekly memo is supposed to say. And what happens in a quiet week when nobody has filed?**

The Research Desk, Anthropic's workshop sample for Claude Managed Agents, sets out the memo's contents in the prompt `memo_task.md`. The memo covers three things:

- which companies filed since the last memo and what changed;
- the two or three themes moving across the watchlist;
- which existing desk notes are now stale and should be refreshed next.

A quiet week still produces a memo, though a brief one. The prompt's closing instruction is: "If nothing on the watchlist has filed since the desk's notes were written, say so in the memo and keep it short."